Marcus is a product manager whose customers keep describing a difficulty with the Model Context Protocol (MCP). He has no fix to propose yet. What he has is a collection of stories, and he wants a place to compare them with other people's and define the problem properly.

That place is an MCP interest group, which exists to identify and discuss a problem rather than to build the solution. Interest groups produce problem statements, use cases and recommendations, and they give input to working groups and to Specification Enhancement Proposals (SEPs). Facilitators lead them. An interest group continues for as long as its topic stays relevant, while a working group ends when its deliverables are complete. Security is one example. Marcus can join the interest group that covers his topic and bring his customers' stories as use cases.